**`messages` and `tools` during and after an async call**

`messages` and `tools` each have a requirement when a Claude API conversation uses async tools, where a custom tool call stays open after a `running` result. While the call runs, `messages` must hold the call and every one of its results. The tool's definition must appear in each later request of the conversation, including after the call ends, or the request returns a 400 error. Mid-conversation tool changes are the way to stop Claude from calling that tool.